**`demo_rules`: running the moderation engine with no model**

`demo_rules` is a hand-written pair of synthetic rules in the Claude Cookbook guide "Content policy enforcement with Claude", used to try the Python engine without any model call. A $1500 bonus gives FLAG with context `{"state": "CA"}` and BLOCK with `{"state": "NJ"}`, where the New Jersey-scoped block rule applies. Setting `bonus_amount_usd` to None gives NEEDS_REVIEW.

```python
from engine import evaluate

demo_rules = [
    {
        "id": "bonus_cap_flag",
        "policy_text": "Sign-up bonuses over $1000 are flagged for review.",
        "action": "flag",
        "when": {"field": "bonus_amount_usd", "op": "gt", "value": 1000},
    },
    {
        "id": "nj_bonus_cap_block",
        "policy_text": "In New Jersey, sign-up bonuses over $1000 are blocked.",
        "action": "block",
        "scope": {"field": "state", "op": "eq", "value": "NJ"},
        "when": {"field": "bonus_amount_usd", "op": "gt", "value": 1000},
    },
]
print(evaluate(demo_rules, {"bonus_amount_usd": 1500}, {"state": "NJ"}).explain())
```